**Will a duplicate group name be rejected?**

*My script relies on the Claude API refusing a rename when another RBAC Group already uses that name. That's how it behaves, right?*

That assumption is wrong. The `name` you set with the Claude API's beta Update RBAC Group endpoint (`POST /v1/organizations/rbac_groups/{rbac_group_id}`) is not uniqueness-enforced, so more than one group can carry the same name. Renaming a group to "Engineering" is possible even when another "Engineering" exists. The stated limit on `name` is length, from 1 to 255 characters. If your script needs distinct names, it has to check for duplicates itself. This endpoint is for Claude Enterprise organizations only and cannot modify identity-provider groups (source type `"scim"`).